Fatima builds internal automation for a publishing house. Her hosted agent has one tool that she wrote herself, and she also wants it to have the tools that come with the platform. She assumes that means a second agent or giving up her own tool.

Claude Managed Agents accepts both in the same `tools` list. The built-in agent toolset is one more entry, with type `agent_toolset_20260401`, next to any custom tools. Its `default_config` in this form enables the toolset and sets the permission policy to `always_allow`. In the Anthropic Python SDK's beta surface, where `MODEL` is her model ID and `find_notes_tool` is her existing `"type": "custom"` definition, the call is:

```python
agent = client.beta.agents.create(
    name="editorial-assistant",
    model=MODEL,
    system="You answer questions about the user's notes.",
    tools=[
        {
            "type": "agent_toolset_20260401",
            "default_config": {"enabled": True, "permission_policy": {"type": "always_allow"}},
        },
        find_notes_tool,
    ],
)
```